A `compaction` block that compaction on demand returned decides how a Claude Messages API conversation with async tools can be shortened. Without that block in `messages`, compaction at a token threshold is available: it is a `context_management` edit and works with running and late results. With the block present, the API rejects compaction at a token threshold. The way forward in that case is to turn the async calls into ordinary calls, after which the `compaction` parameter can be used again.